**What happens when a Claude API memory store is archived twice**

Suppose a script archives a memory store (a container for agent memories on the Claude API) and then sends the same request a second time. The repeat modifies nothing: the response contains the already archived store, unchanged. This is how the beta Archive a Memory Store endpoint, `POST /v1/memory_stores/{memory_store_id}/archive`, treats a store that is in the archived state. Repeating the call does not restore the store either, because archiving is irreversible.